A radio station's playlist agent crashes whenever a click arrives with no position, and shift-clicks to select several tracks act like plain clicks. The developer's driver unpacks the coordinate blindly and ignores the click's text field.

The Claude Python SDK's computer toolset (beta) defines both cases. For `left_click`, `input.coordinate` is `[x, y]`, or `None` to click wherever the cursor is. Its `input.text` names a modifier to hold, such as `"shift"`. The method returns nothing, and Claude reads "Clicked." The `type` method gets `input.text`, and `key` gets `input.text` plus an optional `input.repeat`.

In his `BetaAbstractComputerToolset20260801` subclass, `self.display` is his own desktop wrapper:

```python
def left_click(
    self, context: BetaToolsetCallContext, input: BetaComputerLeftClickInput
) -> None:
    self.display.click(input.coordinate, input.text)

def type(
    self, context: BetaToolsetCallContext, input: BetaComputerTypeInput
) -> None:
    self.display.type(input.text)

def key(self, context: BetaToolsetCallContext, input: BetaComputerKeyInput) -> None:
    self.display.press(input.text, input.repeat or 1)
```